A veterinary clinic's assistant orders lab panels that come back much later. When one arrives, the code sends the receptionist's newest question first and the lab outcome beneath it. The ID is correct, but the request fails with ``unexpected `tool_use_id` found in `tool_result` blocks``, and the original call appears nowhere in the request's `messages`.

The conversation runs on a message thread in the Messages API, so the thread contains the async tool call and the request doesn't. The lab outcome is a late result, meaning one that follows the call's earlier running result. In the first message of the continue request, a late result has to come before any text. Swapping the order, with the `tool_result` block first and the question after it, is the fix for this cause. A request that sends a result on a thread can also get a separate 404 error, `thread_not_found`.